Before a Python handler wakes a self-hosted Claude Managed Agents worker, it needs a verified delivery and the right event type. Verification depends on a signing key, which the SDK client picks up from `ANTHROPIC_WEBHOOK_SIGNING_KEY` in the environment. Type filtering is your code's job: anything that is not `"session.status_run_started"` gets dismissed. The beta method that does the verifying and parsing is `client.beta.webhooks.unwrap`, and `drain()` below is your own coroutine that empties the work queue.

```python
async def handle(raw: bytes, headers: dict[str, str]) -> dict:
    event = client.beta.webhooks.unwrap(raw.decode(), headers=headers)
    if event.data.type != "session.status_run_started":
        return {"status": "ignored"}
    asyncio.create_task(drain())
    return {"status": "accepted"}
```